Faster and cheaper translation, with more concise expressions that sit closer to the style of manga, is how Rei Kuroda described the result of a model migration at the manga startup Orange. Intermediate processing steps also dropped out of the workflow, because the new model could take images as direct input. The model Orange migrated to was Claude 3.5 Sonnet.